Uploading files by hand and repeatedly explaining one's work and schedule are chores that Anthropic set out to remove for Claude app users on April 15, 2025. Claude already worked with Google Docs; from that date it also connected to Gmail and Calendar. With those connections in place, it could securely look through email, read documents and view calendar commitments. Anthropic calls this the Google Workspace integration.